Local sessions show up in a listing, yet every attempt to read their transcripts fails with 503 Service Unavailable. In the Compliance API, that combination is the expected behavior for an organization whose customer-managed encryption key cannot currently be used: metadata stays listed while the messages endpoint withholds content. When the key is usable, customer-managed encryption keys make no difference to how local session transcripts are delivered.